To change a credential that already sits in a vault, a developer using the Claude API needs two identifiers: one for the vault that holds the credential and one for the credential itself. Both go in the URL path, the vault first as `vault_id` and the credential second as `credential_id`, and the request uses POST:

```bash
https://api.anthropic.com/v1/vaults/$VAULT_ID/credentials/$CREDENTIAL_ID
```

This route, `/v1/vaults/{vault_id}/credentials/{credential_id}`, belongs to the beta endpoint named Update a Credential.